**Can I model Claude API error types as a closed enum and reject anything else?**

Better not. The API versioning policy lets the values inside error objects expand, and new `type` values can show up, so keep a fallback branch for types you haven't seen. What stays dependable is the structure. Errors from the Claude API always arrive as JSON, with a top-level `error` object that always holds `type` and `message`, and the response carries a `request_id` field that helps with tracking and debugging:

```json
{
  "type": "error",
  "error": {
    "type": "not_found_error",
    "message": "The requested resource could not be found."
  },
  "request_id": "req_011CSHoEeqs5C35K2UUqR7Fy"
}
```

Log `request_id` next to `error.type` and `error.message`.